A corporate development manager at a manufacturing company is working on an acquisition and already uses Claude for much of her day. She wants to know whether Claude can reach the deal's documents directly, since they sit in an Intralinks data room.

The Claude marketplace lists Intralinks DealCentre AI for this purpose, at claude.com/marketplace/plugins/intralinks-dealcentre-ai. The listing describes it as "AI-powered access to DealCentre AI data rooms for M&A due diligence." It is an MCP server, a connector that gives Claude a set of tools, and it connects Claude directly to a user's deals. The page carries an "Add to Claude" link. With it, the manager could list her deals, search the data room and ask questions about the deal's own documents from within Claude.